# How Claude Code determines the starting permission mode

A permission mode sets which actions Claude can take without asking. When a new Claude Code session opens in a terminal, the mode is resolved in three steps, and the first step that applies settles it:

1. The `--permission-mode` flag, or `--dangerously-skip-permissions`
2. `permissions.defaultMode` in a settings file
3. The built-in default

The VS Code extension follows a list of its own for the conversations it starts.

The built-in default has changed across versions. For ordinary sessions in a terminal or through the VS Code extension, it is `auto` from v2.1.283 onward. In auto mode, a classifier model reviews actions instead of the user. Earlier versions grant the `auto` default only on Pro, Max, Ultra, or Team plans, and only in sessions that fetch feature flags; all other sessions get `default`, the config value for Manual mode. There is also a floor. The built-in `auto` default needs at least v2.1.228 on macOS, Linux, and WSL, and at least v2.1.233 on native Windows, and anything older defaults to Manual.

One exception is bounded by version. Where an organization has the HIPAA configuration applied and the session is eligible for it, v2.1.285 through v2.1.325 start in `default`. Versions outside that range follow the ordinary rule for terminals and the VS Code extension.

Claude Code announces the first occasion on which the built-in default puts one of your sessions in auto mode. A terminal shows the notice once, at the top of the session. The VS Code extension keeps it on the new-conversation screen until you dismiss it.